Embedded sites are websites that an MCP App loads in an `<iframe>` inside its view in Claude, and they call for planning before any build work. Sign-in is one item: Claude passes no session to the embedded site, so the developer needs a plan for how users sign in. Device features are another item. The developer should check which ones the connector's views lose, with the camera as one example.